Picture a dashboard following a Claude Managed Agents session: the network blips, the client reconnects, and an agent message sent during those seconds never shows up. Nothing is wrong with the reconnect. The missing message is the expected result of how the session's SSE event stream, `GET /v1/sessions/{id}/events/stream`, works: it does not replay, so a reconnected client sees only what is emitted from then on. An httpx read timeout leaves the same kind of gap. The paginated list at `GET /v1/sessions/{id}/events` is where the missed events can be read.